**Q: `stop_reason` is `pause_turn`, and the `advisor` block has nothing answering it. Am I supposed to supply a result myself?**

No. With the beta advisor tool on Claude's Messages API, the advisor model runs server-side, so there is no result for your code to write. What you have is a dangling advisor call: the executor model emitted a `server_tool_use` block named `advisor`, and the response ended before a result was attached. Resume the paused turn and the advisor runs then.

This stop reason appears only if no client `tool_use` block in that turn is waiting on you. Had the executor also called one of your own tools, the response would have ended with `stop_reason: "tool_use"`, and the advisor would run after you sent the `tool_result` blocks.